# Decision tree: running the Anthropic Terraform provider from your own terminal

Work through these questions before you sign in. They apply to the Claude API.

**1. Which family of resources does the configuration touch?**

- Claude Managed Agents resources (agents, deployments, environments, vaults, vault credentials, skills, memory): sign in with the default scopes.
- Organization resources (workspaces, members, service accounts, federation, external keys, OpenTelemetry destinations): sign in with `--scope org:admin`.

That flag swaps out the default scopes instead of adding to them, so an admin-scoped login loses what Managed Agents resources depend on.

**2. For Managed Agents, will you change things or only look?**

Your login carries your own role. Creating, changing or destroying agents, deployments, vaults, vault credentials or environments takes a developer role or higher. It may come from the organization or from the workspace your login acts in, and in that workspace the Workspace Limited Developer role qualifies. With a lower role such as user or billing, reads succeed and the API refuses the changes.

**3. Are skills or memory involved?**

Reading a skill already requires at least a developer role. Memory stores and memories require none.

**4. Would an API key be simpler?**

- A workspace-scoped Developer API key handles Managed Agents resources and no organization resources. If it is a personal key scoped to a workspace, your role still limits it, on skills and on reading environments included.
- An Admin API key is not accepted for Managed Agents resources. It is accepted for workspaces, workspace members, external keys, OpenTelemetry destinations and organization user data sources, though changes to members, external keys or destinations should use an `org:admin` token.